The operations lead at a landscaping franchise has one ticket left for the sprint: let Claude click through a desktop irrigation planner. The assigned developer opens the team's Claude Managed Agents setup and searches for a way to give the agent a mouse and keyboard.

That search comes up empty, because Claude Managed Agents does not offer the computer use tool, the feature that provides screenshots plus mouse and keyboard control. On every platform that supports it, including the Claude API, Amazon Bedrock, Claude Platform on AWS, Google Cloud and Microsoft Foundry, the API to use is the Messages API.

The developer builds this job as Messages API requests, on a model such as Claude Sonnet 5.5, with this entry in `tools`:

```json
{"type": "computer_toolset_20260801"}
```

The franchise's application then runs each call Claude makes, such as `screenshot` or `left_click`, in an environment it controls.